**Q: Models discovered from our gateway: how does Claude Desktop learn that one has the 1M-token context window?**

Your gateway signals it in its `/v1/models` response, in either of two ways. On the model object, set `supports_1m: true`, or report a `max_input_tokens` value of 1,000,000 or more. Either one marks the discovered model as supporting the 1M-token context window in Claude Desktop on third-party (3P). The equivalent for a list you write yourself is `supports1m` on an `inferenceModels` entry. You need that form when all your entries are full model IDs and the app skips `/v1/models`, because the gateway's fields then have no effect.